**We're putting Claude apps gateway in front of Bedrock. Do I still have to hand every developer AWS keys so Claude Code can call models?**

No. In the AWS example deployment of Claude apps gateway, the gateway makes the calls to Amazon Bedrock using its own IAM role. Each developer's Claude Code session reaches Claude models through the gateway, which means model credentials never end up on developer machines. What developers do instead is sign in to the gateway through your identity provider (IdP). The gateway itself is a private HTTPS endpoint on your network, so the pattern is: developers authenticate with their IdP login, and the gateway's IAM role handles access to Bedrock. Keep in mind that the AWS setup is a working example to adapt, not a supported production deployment.